**Q: I write all the prompts myself, so what's the actual danger of letting Claude drive a real desktop through the Python SDK?**

Your prompt isn't the model's only input. With the Anthropic Python SDK's computer toolset (beta class `BetaAbstractComputerToolset20260801`), whatever appears on the screen steers the model too. A web page, a document or a message can attempt to get it typing into the wrong window or setting off consequential actions. Unless the target is a throwaway machine, take three steps before running your driver. First, isolate the desktop in its own container or VM per session. Second, gate consequential actions with `confirm`, the callback that approves or refuses each call before it runs. Third, handle everything from the screen as untrusted data.